The **Plugins** card and the **Connectors** card are the two places in the Claude for Government admin portal where extensions are delivered to members. Both sit under **Settings > Config**. Plugins and skills go on the **Plugins** card, and connectors, which give Claude access to another service, go on the **Connectors** card. The people who use these cards are tenant administrators and organization owners, acting for the members they manage.